Arjun's code review service raises Claude's effort when a change turns out to be tricky. In his tests the new level sometimes seemed to arrive partway through a turn, yet on Claude Opus 5.5 with an API key it showed up only on the following turn.

Both timings are expected for the `effortLevel` key of `applyFlagSettings()`, the TypeScript Agent SDK's `Query` method for changing settings on a live session.

```typescript
await q.applyFlagSettings({ effortLevel: "xhigh" });
```

Normally the level applies from Claude Code's next call to the model. Where changing effort keeps the prompt cache, as on Claude Opus 5.5 with an API key or a Claude subscription, it should be expected on the next turn instead. In either case it is applied by the next turn.

The method is only available in streaming input mode and has no Python SDK equivalent.